**Q: I switch every new Code session in Claude Desktop to Verbose by hand. Can it start that way?**

It can, from Claude Desktop v1.52386.0 (2026-09-10), which added a default transcript view setting for Code sessions. The transcript view is the way a session's conversation is displayed, and the choices for new sessions are Normal, Thinking, and Verbose. Pick one under Settings > Claude Code. You can also open a session that is already in Verbose and use its Transcript view menu to make the current view the default. The choice syncs between the desktop app and claude.ai, so setting it in one place covers both.